**We're sizing rate-limit headroom for a Claude API service that uses thinking. Can I leave the reasoning tokens out of the math, since users never read them?**

Leave them in. On the Claude API, thinking tokens count toward your rate limits. They also occupy the context window, together with every other input and output token in the request. The third place they show up is `max_tokens`: thinking is a subset of that parameter, not an extra allowance stacked on top of it. Whatever Claude spends on thinking in a turn comes out of the same `max_tokens` budget as the visible reply, so plan rate limits, window space and `max_tokens` with thinking included.